The Zoom Developer Forums, at https://devforum.zoom.us/, are where the Zoom plugin's Windows Meeting SDK troubleshooting checklist sends developers whose problems are still unresolved. They appear as the fifth and last step under "Still Having Issues?" in the "Common Issues & Troubleshooting Checklist", a document of the partner-built Zoom plugin in the GitHub repository anthropics/knowledge-work-plugins. The four steps before them cover logs, debug output, the SDK version and a working example.